**What shape does `sound` take in `$.theme.set`? A working example would help.**

In a Claude Code mod, the `sound` object holds `ambience` for background sound and `cues` for event sounds. `ambience` has a `layers` list, and so does each cue:

```javascript
const sound = {
  ambience: {
    layers: [{ wave: 'brown', drone: true, gain: 0.2 }],
  },
  cues: {
    done: {
      layers: [{ wave: 'bell', notes: ['C5', 'E5', 'G5'], step: 0.15, gain: 0.3 }],
    },
  },
}
```

This plays soft noise in the background and three bell notes when Claude finishes a turn, unless the user stopped the turn or queued another message. Pass it in the same call as the rest of your theme. It plays only in the Desktop app's Code tab, on Claude Code v2.1.329 or later, once the user has turned sound on.